**A note to the teammate taking over session teardown**

You're inheriting the code that archives, deletes and reconfigures our Claude Managed Agents sessions (beta). Our agents start dynamic workflow runs, jobs spread over many threads, and an open run changes all three operations.

Changing the `agent` is the predictable one. `sessions.update()` answers 400 with `workflow_run_open` whenever a run is open, and paused runs count. Sending an interrupt first won't help, because it ends no run.

Archive and delete can go either way. The server might refuse with a 400, possibly showing `"workflow_run_open"` in `error.details.error_code`, regardless of the session's status. It might also accept the request and end the run. Never treat the refusal as a safety net: if anyone still wants a run's work, hold both requests.

The order that works for all three starts with closing the runs. Either send a `user.message` asking the agent to stop them, or wait until each has sent `workflow_run.status_ended`. Waiting is risky for a paused run, which might not end by itself. For archive and delete, also wait for the session to be `idle`.

If a request does land on an open run, the records differ. An accepted archive ends each open run with `result.type: "stopped"`. You won't see that on the stream: after an archive, neither the run's `workflow_run.status_ended` nor the `phase_ended` of a phase still open is delivered there. List the session's events to read them. An accepted delete leaves no `workflow_run` event reporting that the runs ended, so our tracker has to close them out on its own.